# Questions and answers: slow starts and missing tools with MCP in Claude Code

Claude Code gets extra tools from Model Context Protocol (MCP) servers, which are either hosted at a URL (HTTP) or run as a local program (stdio). These answers cover servers that are slow to start or that offer nothing once connected.

**Why did my server time out at startup?**
It took longer than the startup timeout. A stdio server can be slow on its first run while `npx` downloads the package.

**How do I give it more time?**
Set the `MCP_TIMEOUT` environment variable, whose unit is milliseconds, when launching Claude Code:

```bash
MCP_TIMEOUT=120000 claude
```

PowerShell needs the variable set before the command on the same line:

```powershell
$env:MCP_TIMEOUT = "120000"; claude
```

**My HTTP server is up and still times out with a higher limit. What now?**
Check your version. Before v2.1.299, some connections to working HTTP servers timed out at startup regardless of `MCP_TIMEOUT`. On one of those versions, update Claude Code.

**The server connects, so where are its tools?**
Run `/mcp` in a session and select the server to view its tool list. An empty list means that it started without registering any tools, and the usual reason is a missing environment variable such as an API key. Supply it with `--env KEY=value` on `claude mcp add` or through the `env` field of the server's `.mcp.json` entry. The required variables are listed in the server's documentation.

**What does `tools fetch failed` mean?**
Before v2.1.302, `/mcp` showed that status for a server using protocol revision 2026-07-28 that omitted `resultType`, `ttlMs`, or `cacheScope` from its replies. If you see it on one of those versions, update Claude Code.